An agent halfway through a conversation sometimes needs a tool it did not start with. Appending the definition to the `tools` parameter is the wrong move on Claude models that run the prefix check, since a request that edits `tools` can be refused with a 400 error. The new tool should arrive in a message instead, where the platform supports that. The Claude API feature for this is called add, remove, or turn off tools, and it is in beta.